**What are my options when no plausible prompt edit could beat the scatter between regenerated indexes?**

There are two. This situation arises when the prompt you tune in a Claude app's hill-climb generates an artifact, such as a retrieval index, and the eval scores reads against it. The first option is to build K times per variant and compare build-pooled means, that is, each variant's score averaged over its K builds. The second is to move the lever closer to the score, tuning something with less random generation between it and the measurement. Extra reps over one build are not a third option: they re-score the same artifact and cannot see how much a fresh build would differ.